Ingrid is a copywriter who chats with Claude at claude.ai, and she now wants to experiment with the Claude API for a side project. She is thinking of creating a second email address because she assumes one address can't cover both. She doesn't need to. A person can have both a Claude account, which is for using Claude at claude.ai, and a Claude Console account, which is for accessing the Workbench and the Claude API. The same email address can be used for both. They remain separate accounts even when they share an address, so Ingrid's API project calls for a Console account in addition to her existing Claude account.